**Q: Our call archive is already in S3. I assume I should loop over the files and send each one to Zoom Scribe's `transcribe` endpoint. Correct?**

No. `POST /aiservices/scribe/transcribe` belongs to fast mode, which is meant for one uploaded file and an immediate transcript. When call archives or media libraries already live in S3, the `scribe` skill in the partner-built Zoom plugin for Claude recommends batch mode. Build a batch request with an input prefix and an output prefix, then submit it:

```
POST /aiservices/scribe/jobs
```

Track the job's state by webhook or by polling. Read `/jobs/{jobId}/files` to see success or failure for each file. The last step is to ingest the outputs into search, analytics or storage.